Credential injection, a feature of NVIDIA OpenShell, is not wired up in Anthropic's openshell-policy quickstart, the reference that holds Claude Managed Agents sessions to a signed ceiling on network access. The README lists credentials among the things the quickstart does not cover and says not to put secrets in a sandbox's environment or files.